An agent that repairs failing builds for a mobile banking app sometimes tries the same three fixes over and over. Its developer wishes it could stop partway, ask a second model how to proceed, and then carry on.

Claude Managed Agents (beta, header `managed-agents-2026-04-01`, which the SDK sets automatically on `client.beta.agents.*` and `client.beta.sessions.*` calls) offers this as the advisor: a model that the agent consults mid-turn for strategic guidance. It suits planning an approach, getting unstuck, and reviewing work before finishing. The advisor is configured as the `advisor` member of the agent's `multiagent` block, with the shape `{"type": "enabled", "model": "<model id>"}`:

```python
multiagent={
    "type": "multiagent_20261001",
    "advisor": {"type": "enabled", "model": "claude-opus-5-6"},
}
```

The advisor belongs to the session's primary thread, the main thread as opposed to any thread spawned for delegated work. In this block, `subagents` and `workflows` stay on unless they are disabled.